Sazabi, according to its listing in the Claude marketplace, takes in logs and traces from across a user's stack. The listing says the platform detects bugs, outages and unusual activity automatically, with no monitors for the user to set up. Once Sazabi has detected such a problem, it investigates it to find the root cause. Sazabi presents itself as an AI-native observability and security platform.